`pa_dates.earnout_milestones` is where the integration-management skill, in the corporate-legal plugin of Anthropic's claude-for-legal repository, has Claude store any earn-out measurement and payment dates found in a purchase agreement. The owner is always "finance":

```yaml
earnout_milestones:
  - description: "[milestone]"
    measurement_date: "[YYYY-MM-DD]"
    payment_date: "[YYYY-MM-DD]"
    owner: "finance"
```

During the same initialization step, the skill also directs Claude to extract the Required Consents deadline and the escrow release date or dates from the agreement.